**Q: Is there anything slow in publishing a Linked billing app that I should start early? I'm building the project timeline.**

Put DNS first. When you publish a Linked billing app, which belongs to the Claude Platform OAuth beta, the Claude Console can ask you to prove that you control the app's domain by adding a DNS TXT record. A DNS change can take up to 48 hours to take effect, so begin well ahead of the date the app has to be live.

You don't need to wait for the submission dialog box to see the record. Open the app's page in the Console and use the **Prove your domain** step in the checklist. That step sets the app's homepage and gives you the record early, so you can hand it to whoever manages your DNS.